Getting the newest release of a Claude Code plugin that its marketplace offers is the job of the `update` subcommand, run from a shell or script as `claude plugin update <plugin> [options]`. For the plugin `formatter` from the marketplace `my-marketplace`, that is `claude plugin update formatter@my-marketplace`. A session that is already open loads the new version once you enter `/reload-plugins` in it; otherwise the new version takes effect when the next session starts.